An email digest for a university's real estate office should carry a readable lease summary. Instead, recipients get a printed Python list of objects, because the developer dropped `response.content` straight into the message body after the final call to Claude Opus 5.6.

In the Claude API's Python SDK, `response.content` holds content blocks, each with a `type`. Anthropic's legal meta-summarization example, which summarizes chunks of a long document and then combines those summaries, pulls out the summary string like this:

```python
response = client.messages.create(
    model="claude-opus-5-6",
    max_tokens=16000,
    system="You are a legal expert that summarizes notes on one document.",
    messages=[
        {"role": "user", "content": final_summary_prompt},
    ],
)

summary = next(block.text for block in response.content if block.type == "text")
```

Here `final_summary_prompt` is the prompt that holds the chunk summaries. The last line walks through the blocks and returns the `text` of the first one whose type is "text", which is the string the email needs.